**What's the right way to make Claude Fable 5.2 think less? I assumed a prompt instruction would do it.**

That assumption fits the previous model. Claude Fable 5.1 usually obeyed a prompt line like this one:

```text
answer directly without deliberating
```

On Claude Fable 5.2, adding it does not stop the model from thinking when effort is `medium` or higher. The control to use is the effort level, which on Claude Fable 5.2 governs how much the model thinks, along with tool calls, turn duration, and token use. Delete think-less lines from the prompt and lower effort instead. The default for Claude Fable 5.2 on the Claude API is `high`, so test lower levels against your own evals.